A developer at a food delivery company needs one TLS option turned on so that a new courier-scheduling MCP server works through the Claude Enterprise MCP tunnel. She is about to paste a second `upstream` block at the bottom of the config and write the option as one dotted key.

All routes share the proxy settings, so her change must keep what the other servers need. She reuses the existing `upstream` key and reads each dot in a setting's name as a nested key. The setting `upstream.tls.include_system_cas` looks like this in chart values:

```yaml
gateway:
  config:
    upstream:
      tls:
        include_system_cas: true
```

In chart values, proxy settings live under `gateway.config`. On Docker Compose, they live in `config/mcp-proxy.yaml`. She merges the new lines into the `upstream` block that's already there and leaves its other entries in place.